Consider this request to Claude: "Make a skill for my Monday status deck. Pull last week's updates from [the tool], make a five-slide Claude Slides deck for the team leads, and check each number against its source before you finish." It names the origin of the updates, the artifact kind, the readers and the pre-send check. Describing a process that way in chat is all you do, since Claude writes up the result as a skill, reusable instructions for that type of artifact work.